**Three calls, two errors**

*Question:* Shortest path from nothing to a working Claude tool runner in Go? And where do my `err` checks go?

*Answer:* The beta tool runner in the Anthropic Go SDK takes three steps: define a tool, create a runner, run it. The first and last steps return an error. `NewToolRunner` returns only the runner, so assign it to a single variable.

```go
weatherTool, err := toolrunner.NewBetaToolFromJSONSchema(
    "get_weather", "Get current weather for a city", handler)
if err != nil {
    log.Fatal(err)
}

runner := client.Beta.Messages.NewToolRunner(
    []anthropic.BetaTool{weatherTool}, params)

message, err := runner.RunToCompletion(ctx)
if err != nil {
    log.Fatal(err)
}
```

Here `handler` is your function that performs the tool's work, `params` is an `anthropic.BetaToolRunnerParams`, `ctx` is a `context.Context`, and `message` holds Claude's final response.